Elena runs infrastructure for a media company whose cloud systems all use encryption keys her team manages. She wants a Claude Workspace to follow the same pattern, and plans to try a test key first and swap in the real one later.

The feature she needs is the `external_key_id` parameter of Update Workspace (`POST /v1/organizations/workspaces/{workspace_id}`, in the Claude API's beta organization API). It takes the ID of a customer-managed encryption key (CMEK) configuration, which is created with the External Keys API. Once it is set, data stored for that Workspace is encrypted with the referenced key. CMEK must be enabled for the organization first.

Her swap plan won't work. The field is write-once: an attached key cannot be detached or replaced, so the first key she attaches has to be the one she means to keep.

```json
{
  "external_key_id": "<key configuration ID>"
}
```